Following the events of a Managed Agents (beta) session thread from a Go program starts at `client.Beta.Sessions.Threads.Events`, and following the session itself starts at `client.Beta.Sessions.Events`. Capitalizing the Python and TypeScript method `stream` into `Stream` gives the wrong name in both places. Go's streaming method is `StreamEvents`, so the full calls are `client.Beta.Sessions.Threads.Events.StreamEvents` and `client.Beta.Sessions.Events.StreamEvents`.